**Errors from Get Queue Statistics**

Get Queue Statistics, the beta Claude API endpoint at `GET /v1/environments/{environment_id}/work/stats`, can fail with two listed error codes: `claude_code_key_creator_not_member` and `organization_on_hold`. Both come with HTTP status 400. The code is the value of `error.details.error_code` in the response body. These two are in addition to the general HTTP errors that any Claude API method can return.